**Good coordination still needs a delegation cap when cost matters**

A multiagent system works smoothly when its members rarely overwrite one another and when a checking agent can usefully review a writing agent's output. Claude Opus 5 provides both qualities as a coordinator: collisions between agents are few, and the writer-verifier pattern is effective. Skill at coordination does not settle the question of spending, so a developer running a cost-sensitive workload on Claude Opus 5 should place a cap on how much it delegates to subagents.